Some contract terms are beyond what a contracts manager at a construction supplier may approve alone. Facing a subcontractor agreement with one alarming provision, he needs a clear test for when to send a clause up the chain.

The `/review-contract` skill in the Legal plugin of Anthropic's knowledge-work-plugins repository supplies that test through its RED (Escalate) label. A clause is RED when it falls outside the acceptable range, triggers a defined escalation criterion, or poses material risk. Acceptable ranges and escalation triggers come from the organization's playbook, its record of negotiation positions kept in local settings such as `legal.local.md`. A RED clause requires senior counsel review, outside counsel involvement, or sign-off from a business decision-maker. That separates it from YELLOW (Negotiate), which calls for negotiation without escalation. The skill does not give legal advice, and qualified legal professionals should review its analysis before it is relied upon.